A user with a design in a Figma file or a screenshot can ask Claude to match it in their app. The same user can request that the app be connected to an outside service, such as Stripe or an API of their own. Both requests appear in Bubble's Claude marketplace listing as things Claude can be asked to do through the Bubble MCP, which is in beta.